# Test Plan: Confirm That the Data Retention Exemption Is Active

**Purpose.** The data retention exemption lets an organization that already has Legacy zero data retention (Legacy ZDR) use supported Covered Models, the models that require data retention, under Legacy ZDR. A company can get it through the application for Enterprise Frontier Safeguards (EFS), which is in beta. One request shows whether it's active.

**Eligibility.** The organization is for internal use, already has Legacy ZDR, and doesn't have HIPAA readiness turned on. An exemption from this application doesn't cover Cyber Verification Program requests.

**Preconditions by platform**

- **Claude Platform:** The organization was marked **Internal use** during setup in the Verification Portal. Accepting the EFS terms isn't a precondition. They are required for EFS or Enterprise Data Controls, while eligible organizations get the exemption either way. To finish with the exemption alone, click **Finish without terms** if the terms appear, or **Cancel** if that button is absent. Either button preserves the use you marked and leaves you free to accept the terms later. Neither one creates a new organization.
- **Claude Platform on AWS, or Claude Models on Google Cloud (Anthropic managed):** The organization has been set to internal use through your account team or support. An eligible organization gets the exemption from that point.

**Procedure.** From a Legacy ZDR workspace inside the internal use organization, send a request to a supported Covered Model.

**Reading the result**

| Case | Outcome |
| --- | --- |
| Exemption active, supported model | The request succeeds. |
| No exemption | The request fails with a data retention error. |
| Model the exemption doesn't support | The request fails with the same error. |

Because the last two cases look alike, confirm that the model is supported before you conclude that the exemption is missing.